A buy-side analyst finds that his notes on each rival differ in shape: one has margins, another has only commentary. He wants every company covered the same way.

Step 6, competitor deep-dives, of the competitive-analysis skill in Anthropic's anthropics/financial-services repository calls for two tables per competitor. The metrics table holds revenue, growth, gross margin, market cap, profitability, customers, retention and market share. The qualitative table follows this layout:

```
| Category | Assessment |
|---|---|
| Business | What they do (1 sentence) |
| Strengths | 2-3 bullets |
| Weaknesses | 2-3 bullets |
| Strategy | Current priorities |
```

Each rival in his deck would therefore get the same eight numbers, a one-sentence description of its business, two or three strengths, two or three weaknesses and its current strategic priorities.